**Q:** An `agent.custom_tool_use` event just landed in my Claude Managed Agents stream (Python SDK). Which fields am I supposed to look at, and does the SDK supply the approval prompt?

**A:** Three fields drive the handling. `event.name` identifies the tool, `event.input` holds its arguments, and `event.evaluated_permission` says how to treat the call: allow, ask or deny. In a loop that you write, the functions that run the tool and collect approval are also yours, for example `call_tool(name, input)` and `approved_by_user(name, input)`.

```python
match event.evaluated_permission:
    case "allow":
        ...  # call_tool, then send user.custom_tool_result
    case "ask":
        ...  # approved_by_user, send user.tool_confirmation,
             # then run and send the result only if approved
# deny: do nothing, the server answers the call
```

Permission policies on custom tools first appeared in `anthropic` 2.19.0.